An agent loop may be built to rewrite its system prompt or tools, revise old messages, or condense earlier turns into a summary. On Claude models with preserved thinking, avoid all of these, since each one invalidates the thinking blocks that follow and can lead to a 400 error from the Claude API. Keep the history append-only, adding turns without changing prior ones, and turn to two alternatives: server-side context management and mid-conversation system messages.